"Start with your values" is step 1 of building a context document, a reusable summary that gives AI context about an educator, in Claude Academy's AI Fluency for K-12 Educators course. It takes about 5 minutes and is done in the educator's own notes. The educator jots down four things: what students should become because of their teaching (for example independent thinkers or confident learners), their most ambitious classroom goal, which of those goals careless AI use could undermine, and one way AI might free up time for higher-impact work.